The administrator at a video game studio wants every future workspace for its dialogue-writing tools to use the same Amazon S3 bucket and the studio's own encryption key. So far she has pasted both names into chat whenever a team asks.

On Claude Platform, the Enterprise Frontier Safeguards (EFS, in beta) policy for new workspaces holds these rules for the whole organization. It can express three kinds of requirement:

- Anthropic Human Review must be on, or must be off. This setting is under **Who reviews flagged cases?**
- New workspaces must use customer-owned storage (the organization's own bucket) or a customer-managed key (a key created in its own key management service).
- New workspaces must use a specific named bucket or key.

Because she wants one exact bucket and key, she names them under **Policy for new workspaces** on the Claude Console's Data retention page.